`OTEL_METRICS_INCLUDE_REPOSITORY` is an environment variable that Claude Code added in version 2.1.269, dated September 11, 2026. Its purpose was to tag Claude Code's OpenTelemetry metrics and events with `vcs.*` attributes, which describe the repository. Commit events were a special case in that release: they get `vcs.ref.head.*` attributes together with `OTEL_LOG_TOOL_DETAILS`.